# Continuing when only a background agent was running

An SSH remote session's engine, the Claude Code process on the host, can end at a moment when Claude has no open turn but still has a background agent at work. If Claude Desktop has stayed open, it can launch a new engine and tell Claude to continue in that situation too, no more than once between any two messages from the user. The usual limits hold: leftover commands aren't looked for first, and continuing ends after three continues or 24 hours. The version required is Claude Desktop 19.28495.1 or later.